**The `decision` object of a Claude Code PermissionRequest hook**

`PermissionRequest` is the Claude Code hook event that runs when Claude Code is about to ask the user for permission to use a tool. A hook on this event can answer for the user by returning a `decision` object that allows or denies the request. The object comes on top of the JSON output fields that every hook may return. Exit code 2 is not read as a decision on this event, so only the `decision` object grants or refuses the permission.